Unified Claude is the Claude Enterprise experience that merges chat and Cowork. Cowork becomes part of every conversation, so there is no separate place to open. A user starts a conversation and asks for what they need without labeling it as a task, because Claude decides whether the request calls for a quick answer or a bigger task. A quick question still gets a quick answer. Unified Claude isn't yet available to organizations using zero data retention for Claude Code, the HIPAA-ready configuration, or customer-managed encryption keys.